**Q: What actually happens when my Claude Agent SDK query runs out of budget? And can the final cost go over the number I set?**

Once spend reaches `maxBudgetUsd` (TypeScript) or `max_budget_usd` (Python), Claude Code refuses to spawn more subagents and returns `Budget limit reached`. It also stops any background subagents still running.

A turn that reaches the cap ends with a result whose subtype is `error_max_budget_usd`, and the reported cost is at or above the cap. With a $5 limit you see `5` or more, so the figure can exceed your number. A query that stays under the cap ends with `success` and the estimated cost. This behavior applies to TypeScript SDK v0.3.219 and Python SDK v0.2.127 and later; upgrade earlier releases before relying on it.